A financial analyst opens a chat on Monday and asks Claude questions for an hour. At 14:00 UTC, Claude creates a file in that chat. The company's administrator wonders when that conversation begins to register in the usage figures.

Under the rule that Anthropic announced on Nov 20, 2026, the Claude Enterprise Analytics API counts a chat in Chat and Cowork unified as a session from the first time each UTC day that Claude successfully runs a Bash command or creates or edits a file in it. The session lasts until that UTC day ends.

If the analyst's chat has switched to this gradually released rule, it counts as a session from 14:00 UTC until Monday ends in UTC. On Tuesday, the count starts again only when Claude successfully runs a Bash command or creates or edits a file there.